**Q: A crawler hitting my site says it's from Anthropic. How can I check whether that's true?**

Look at the source IP address of the requests. Anthropic provides a list of IP addresses for its crawlers, and if the crawler's source address appears on that list, it indicates the traffic is coming from Anthropic. The Anthropic bots you may see are ClaudeBot, Claude-User and Claude-SearchBot.

Use the list to identify traffic, and avoid relying on it as a blocklist for opting out. Blocking those addresses gets in the way of Anthropic reading your robots.txt file, so it may not work correctly or guarantee a lasting opt-out. The opt-out itself has to be made in robots.txt.